One company runs two front ends for its furniture assembly helper: a web app on the Anthropic TypeScript SDK and a tablet app that talks to the Claude Messages API over plain HTTP. The team wants one shared routine for failures that happen halfway through an answer, and finds that it only ever fires on the tablet.

The two integrations learn about a mid-stream error differently. The direct HTTP client reads the server-sent events itself, so it sees one named `error`, for example:

```sse
event: error
data: {"type": "error", "error": {"type": "overloaded_error", "message": "Overloaded"}}
```

Code using the SDK is never handed that event. The SDK ends the stream, and the code that was reading it gets an error instead. The tablet app should therefore check event names, while the web app handles the error at the place where it reads the stream.